**Finding outdated or conflicting instructions in Claude Code**

Instructions spread across `CLAUDE.md` files, skills and other configuration can go stale or contradict each other. On Claude Code v2.1.283 or later, you can have Claude check for both problems by entering `/doctor prompt-audit` at the prompt. Adding the `prompt-audit` subcommand replaces the usual behavior of `/doctor`: the setup checkup is not run, and the instructions are what get examined.